The Leadfeeder connector is the part of the Leadfeeder plugin for Claude that gives Claude access to the user's Leadfeeder data. It is included in the plugin alongside the six skills: Getting Started, Daily Visitor Brief, Visitor Company Brief, Find My Buyer, Outreach Companion and Add to Pipeline. Leadfeeder is the service that shows which companies are on a user's website.